The escalation timeout in the fictional example ONCALL.md of Anthropic's oncall-kit sends a page-severity finding that stays unacked for 15 min to @eng-escalation, once. An ack is a reply or 👀 from a person in the incident thread; bot posts don't count. The policy says "One escalation only — never a loop." Should the escalation go unacked as well, the terminal step is an `[UNACKED]`-prefixed @here in `#checkout-oncall` with the rabbit-holes-eliminated list attached.